**Distinguishing a new admin grant from a role change**

Granting a user an admin role on a parent organization and changing a role the user already had are logged under the same Claude Compliance API activity type. A new grant has the `action` value `added`, a change has `role_changed`, and `unspecified` can also appear. In either case, `role` reports the role now held on the parent organization. The type returned by `GET /v1/compliance/activities` is `parent_organization_member_updated`.

```json
{
  "type": "parent_organization_member_updated",
  "action": "role_changed"
}
```